An interoperability developer keeps his organization's claims on a health-data server as structured resources with nested lists. He asks how those nested records will fit a screening tool that expects flat tables.

His server speaks FHIR, which the LOAD-CLAIMS guide of the fraud-detection skill in anthropics/healthcare supports. Claude asks for the server's base URL and a bearer token, or for an ndjson export (one JSON record per line). An export can be previewed like this:

```
head -n 5 *.ndjson | jq '.resourceType, .item[0], .diagnosis[0]'
```

The converter for FHIR is `ingest.js`, and it flattens each Claim resource with three mappings. `Claim.item[]` becomes claim lines, `Claim.diagnosis[]` becomes diagnoses, and `Claim.provider` fills `billing_npi`. The developer can choose between handing over live access and producing the export, since the guide accepts either.